The list-group-members request of the Admin API, `GET /v1/organizations/rbac_groups/{rbac_group_id}/members`, shows who is in a Claude Enterprise group. Entries arrive oldest first in a `data` array, each with a `user_id` and `email`, and the response also has `has_more` and `next_page`. Only people who are currently members of the enterprise's organizations appear. As a result, a page may be shorter than `limit` even though `has_more` is `true`. Call it with an Enterprise Admin API key scoped `read:rbac_groups`.